The data-visualization skill of the Data Analyst plugin in Anthropic's anthropics/knowledge-work-plugins repository names the histogram as the best chart for a distribution. Its alternatives are the box plot, which it suggests for comparing groups, the violin plot and the strip plot. Correlation between two variables calls for a scatter plot, or a bubble chart that adds a third variable as size. For correlation among many variables the skill recommends a heatmap of the correlation matrix, with a pair plot as the alternative.